**A marketplace `ref` that is a commit id**

A marketplace's `ref` began pinning certain plugins in Claude Code 2.1.359 (January 5, 2027). The rule covers plugins that are listed with their marketplace's own git address. If the marketplace's `ref` is a commit id, those plugins stay at that commit. A plugin that names a `ref` or `sha` itself is the exception and is not held to the marketplace's commit.